# Changing versus archiving the operator service account

In Linked billing, a beta feature on the Claude API, an OAuth app has one operator service account: the non-human account in your Claude organization that bills linked customers. It bills either with its own credential or through a customer's own OAuth access token. Changing that account and archiving it do different amounts of damage.

Both actions break refreshes. `auth.claude.com` answers any refresh of a working token with `unauthorized_client`. For a token that was revoked or expired already, a change produces `invalid_grant`, while an archive can produce either of the two errors.

A **change** leaves one billing path open. Shortly after it, the customer access tokens that you hold stop billing customers, and so do requests made as the earlier service account. Requests made as the new operator can still bill your linked customers. The exception is an app where you turned off operator-only authentication, since then only customers' own access tokens can bill.

Recovery from a change has two parts. First, have your back end authenticate as the new account, which must be a member of the app's default workspace (the workspace where customer-token requests run). Second, link again every customer whose tokens you use, following the "Link a customer again" guide. A customer whom you bill purely as the operator needs no further action.

An **archive** leaves no path open. Nothing can bill as the app, and `auth.claude.com` refuses all code exchanges, until a new operator service account is in place. The Claude Console reports that the service account no longer exists and shows **Delete app**, although recovery doesn't require deleting the app.